Suppose the Claude Code CLI is connected to Microsoft Foundry, but the model name in its request has no matching deployment among the Claude models deployed in the Foundry resource. Correcting this takes one of two actions: change the set or pinned model to a deployment name that exists, or add the deployment. Among the errors that can point to this name mismatch is the message `There's an issue with the selected model`.